**Glossary: terms behind a rejected Workload Identity Federation exchange**

On Claude Platform, Workload Identity Federation (WIF) accepts a JWT from your identity provider at `POST /v1/oauth/token` and returns a short-lived Anthropic token. These terms come up when it refuses.

**Assertion denial.** A rejection of the submitted JWT. It always arrives as `401 authentication_error` with the message `Authentication failed`, in the standard API error shape. Distinguishable errors would let callers probe rule configuration.

**Authentication history.** The Claude Console page at `https://platform.claude.com/keys/workload-identity?tab=history`, where an attempt's entry records why it was denied.

**`invalid_request_error`.** The `400` family. Its messages name the fault outright. Such requests are absent from the history because rejection happens before the rule's organization is confirmed.

**JWKS (JSON Web Key Set).** The issuer's keys, used to verify the JWT. A failed fetch, a stale set, or a signing key that isn't in the set produces a `401`. In `inline` mode, update the issuer with the rotated keys. In `discovery` or `explicit_url` mode, confirm that the endpoint is reachable on port 443.

**`match` block.** The conditions in a federation rule that a verified JWT's claims must satisfy. `subject_prefix` is case-sensitive, and `audience` requires an exact element match. To find a mismatch, decode the JWT and compare claim by claim.

**`match_subject_prefix`.** The deny reason shown when `sub` fails the rule's `subject_prefix`.

**Skew window.** A 30-second leeway. A JWT whose `exp` lies further in the past is denied. Check that the provider projects a fresh token and that the SDK rereads the token file.

**`workspace_id_required`.** The deny reason shown when the rule spans multiple workspaces and the request names none.